For an internal admin panel at a translation agency, a developer needs a table of the addresses where Anthropic sends alerts, showing which are switched off and why.

Each row maps to an endpoint in organization webhooks (beta, Claude API), managed under `/v1/organizations/webhooks`:

```json
{
  "id": "wep_011CZkZDf8HnUq2mTxRbVn4s",
  "url": "https://example.com/anthropic-webhooks",
  "name": "Storage alerts",
  "description": "",
  "enabled_events": ["external_storage.failed", "external_storage.recovered"],
  "state": "enabled",
  "disabled_reason": "",
  "created_at": "2026-10-20T19:00:00Z",
  "updated_at": "2026-10-20T19:00:00Z"
}
```

Anthropic sets `id`, which begins with `wep_`, along with `created_at` and `updated_at`. `enabled_events` is an array of event type strings, and a create request needs one or more. `name` and `description` are optional text for the agency's own use. The on/off column reads `state`, either `enabled` or `disabled`. The reason column reads `disabled_reason`, which explains why Anthropic disabled the endpoint and is otherwise empty.